The Revnu connector, which lets Claude hand go-to-market work to the Revnu AI growth agent, routes outgoing items through a review queue. Its Claude marketplace listing says that anything to publish, post, launch or send goes to the user's review queue. The user then approves each item themselves, and does so in the Revnu app inside Claude.